A museum's web developer points Claude Code at a photograph in the `gallery` folder and notices that the folder's own instructions were never picked up.

Those instructions sit in a nested `AGENTS.md`, one in a subdirectory below the project root. Claude Code's built-in agents-md mod attaches such a file only on a text `Read`. The engine is broader with a directory's `CLAUDE.md`: it also attaches it for a file `@`-mentioned in the prompt, for the IDE's opened file or selection, and for the `Read` tool's notebook, image and PDF results.

The image result therefore brought in nothing, and a text `Read` under `gallery` is what attaches the folder's file. This holds in the modes `claude-md-or-agents-md` (the default) and `claude-md-and-agents-md`. The mod's README explains such gaps as loader facts that plugin events cannot reach today.